Daniel makes a tutoring app whose sidebar lists the skills the agent can use. After a teacher's new skill goes live, he has been keeping his own list of names by hand so the sidebar looks current.

The TypeScript Agent SDK hands him the list directly. Calling `reloadSkills()` on the running query returns a `SDKControlReloadSkillsResponse`:

```typescript
type SDKControlReloadSkillsResponse = {
  skills: SlashCommand[];
};
```

The `skills` array holds the skills available once the reload has finished. Each item has the `SlashCommand` shape, the same one that `supportedCommands()` returns, so any rendering code Daniel wrote for that method's results can draw the skills sidebar too.

```typescript
// q is the Query object that query() returned
const { skills } = await q.reloadSkills();
console.log(skills);
```